**Availability guide: Claude Desktop v20.12914.0 by provider and platform**

Claude Desktop v20.12914.0 was released on 2026-12-31 with Claude Code 2.1.358 bundled. Several of its additions depended on the cloud provider, the operating system, or the admin tool. The table covers third-party (3P) deployments.

| Addition | Available | Limits |
|---|---|---|
| Claude models by name in the model list | In Setup, and in the Enterprise Admin Console for Amazon Bedrock outside the US | No names for Bedrock Mantle, AWS GovCloud, or Vertex AI in a single region |
| Code sessions over SSH for AWS IAM Identity Center or Google sign-in | To Linux and macOS hosts | Users signed in on the host too, with one exception |
| `builtinBrowserDataImportEnabled` | With `builtinBrowserEnabled` on, off by default | Only Firefox on Windows, and not with the Enterprise Admin Console |

Models marked (global) in the list let AWS process requests in any region.

The SSH exception was Claude Models on Google Cloud (Anthropic managed) with default scopes. There, Claude Desktop sent its sign-in token to the hosts that the administrator allowed.

Browser import brought over another browser's cookies and, from Chrome-based browsers, saved site data. Claude could use those sites signed in as the user.

One general change was specific to some Windows 10 computers. After 2 blue screens with stop code PAGE FAULT IN NONPAGED AREA within an hour, Claude started in another way for 90 days, which may avoid a known cause. The Code tab's terminal and `!` commands didn't work then.